Lucia, a product manager at a small startup, is about to start changing the slide-deck agent in Anthropic's Eval-Driven Agent Development workshop. Her worry is that after a few edits she will have forgotten how the original version scored, and will not know whether a change helped.

The workshop solves this with a baseline, a stored score that later results are compared with. The first time she grades, Lucia passes `--baseline`:

```bash
npm run eval -- --all --baseline
```

That records the score as the baseline. Future runs, such as `npm run eval -- --all`, then show deltas, meaning the differences against that recorded result.

If a teammate asks later what the starting scores were, she can display the stored baseline eval results again at any point:

```bash
npm run show-baseline
```